A frontend developer's agent only wants to download a public schema file, but its access request stalled in review. Could it have gone through on its own? Under NVIDIA OpenShell's `auto` mode, proposals auto-approve when the prover, the gateway's automated check, finds none of its four categories. L7 (application-layer) rules against hosts with no credential in scope qualify, such as public-content fetches from CDNs, schema URLs and public API discovery.

The OpenShell v0.1.2 policy advisor guide in anthropics/claude-quickstarts advises looking first at whether the host actually needs a credentialed binary. A public-content GET often does not, and switching to a different host or removing the credential dependency makes the finding go away. Credentialed mutations are different. They are supposed to escalate, so the agent proposes the narrow rule and waits for review.